Being cleared to use a feature yourself doesn't settle whether you may extend it to the customers you serve with Claude. Ask your Anthropic account team about permission to extend it, or go to the Anthropic sales team (claude.com/contact-sales) when you have no account team. If your company lacks even the clearance for its own use, submit that application before anything else. This sequence applies to Enterprise Frontier Safeguards (EFS), where offering it to customers is in beta and needs Anthropic's approval.